**What format does a Zoom chatbot message take?**

A developer sending a message from a chatbot into Zoom Team Chat builds it as JSON arranged like a card, with a heading area and a series of content blocks. This is how the Chatbot API structures messages, according to the team-chat skill in the Zoom plugin for Claude, a partner-built plugin in the anthropics/knowledge-work-plugins repository. The skill notes that these card-like JSON structures are often called "message cards".